**Decision guide: restricting write tools or all MCP approvals in Claude Desktop on 3P**

Administrators of Claude Desktop on 3P (third-party deployments) can tighten saved "Always allow" approvals for MCP tools at two levels. The right key depends on how much prompting the organization accepts.

*Choose `mcpWriteToolsAlwaysAllowEnabled` set to off when only tools that are not marked read-only are the concern.* This boolean, available since 19.9903.0, is what lets people pick "Always allow" for those tools. With it off, their saved approvals for such tools stop applying, yet they can allow a tool for one task. Scheduled tasks are untouched and keep their approvals.

*Choose `mcpPersistentAlwaysAllowEnabled` set to off when approvals should last no longer than a call or a session.* Its effects reach further. Live artifacts ask at every call, unless the organization provides the server and sets the tool to `allow`. In the built-in browser, Claude opens a saved private-network site without asking, but it asks before it reads or acts on that site.

*Add `mcpScheduledTaskApprovalLifetimeDays` when the stricter choice would disrupt scheduled work.* While `mcpPersistentAlwaysAllowEnabled` is off, a lifetime of 1 or more days returns the persistent option to scheduled tasks and to nothing else.

Setting both approval keys to off gives the same result as the stricter one alone, since the write-tool key has no effect while `mcpPersistentAlwaysAllowEnabled` is off.